# How to hot-fix a tool's schema in a live conversation (Python, Claude API)

Suppose a warehouse assistant has a `find_shipment` tool, and its schema needs a new `carrier` field while conversations are in progress. The beta `inline-tools-2026-09-15` handles this with a tool change by value, meaning the new definition is sent inside a message.

**1. Leave `tools` alone.** Every request resends the array exactly as the first request had it.

**2. Append one system message** with the complete new entry: name, description and `input_schema`.

```python
messages.append({
    "role": "system",
    "content": [{
        "type": "tool_addition",
        "tool": {
            "type": "tool_definition",
            "definition": {
                "name": "find_shipment",
                "description": "Find a shipment by tracking number and carrier.",
                "input_schema": {
                    "type": "object",
                    "properties": {
                        "tracking_number": {"type": "string"},
                        "carrier": {"type": "string"},
                    },
                },
            },
        },
    }],
})
```

**3. Send the request with the `inline-tools-2026-09-15` beta header.** The name already exists and the definition differs, so the new version replaces `find_shipment` from this message on. The same shape with an unused name adds a brand-new tool.

**4. Retry freely.** When retry logic sends the same definition again, the identical definition has no effect.

**5. Choose a single spot for a cache marker.** If you use prompt caching here, `cache_control` goes either on the `tool_addition` block or inside `definition`, and not in both places. A definition marked `defer_loading: true` must not carry `cache_control` at all.

If the fix itself turns out to be wrong, append another `tool_addition` with the corrected definition. Changing the message from step 2 after it has been sent is an edit to the history, and preserved `thinking` blocks are verified against that history.